**Scheduled tasks in Claude for marketing reports**

Scheduled tasks are jobs that Claude runs on a regular schedule. They suit marketing work that comes around repeatedly, such as a weekly channel readout or a monthly campaign report. Check the numbers Claude produces against the reports they came from before you present them. Scheduled tasks also have their own approval mode, and a new one may be set to act without asking, so open it after creating it and check the mode.